While writing a data-model diagram for a board-game rules assistant, a developer draws an arrow meaning "removing a session removes its safety review". For self-hosted Claude Managed Agents the arrow is wrong.

The reviews come from risk detection, which checks agent sessions for risky acts. They are kept in your own database with no expiry, and they stay after the session they describe is deleted. Clearing sessions does nothing to them.

What removes reviews is time-based retention. Set `risk_detection.retention_age` in the server's settings file and apply the change:

```yaml
risk_detection:
  retention_age: 672h
```

The setting deletes both reviews and past checks, and the deletion can't be undone. It starts about a minute after the change is applied and carries on if risk detection is later turned off. The diagram should show reviews with a lifetime of their own.